The self-hosted runner's handling of git changed in Claude Code 2.1.283. In lifecycle hooks, git skips a repository's Git LFS `pre-push` hook, ignores a writable system `core.hooksPath`, and does not sign commits without `--configure-git`. A further change concerned `GIT_SSL_CAINFO` and `GIT_SSL_NO_VERIFY` under Anthropic-managed git: the runner's own git always verifies Anthropic's git route, and warning lines say what applies where.